CLAUDE.md gives team knowledge a place that Claude Code actually reads. Information that used to live in individual engineers' heads or on wiki pages is written into this one file, and the agent reads it at the start of each session. The whole team maintains the file rather than a single owner, and it is revised whenever a mistake is made.